**Q: How should I decide which of Anthropic's self-service analytics practices to adopt?**

Anthropic's data team says in its June 2026 article on self-service analytics with Claude that not all of its best practices will be appropriate for every data team. It recommends aligning with the organization by asking five questions:

1. How important is a correct answer today versus in the future?
2. How is the complexity of the business expected to change over time?
3. How technical is the intended audience of the output?
4. How much is the company willing to spend for improved accuracy?
5. What is its comfort around access controls and internal data privacy?

On the spending question, the team found that processes like adversarial validation can significantly improve accuracy, but often at higher cost and latency.